**Q: My understanding is that Minutes Conversation Memory keeps my audio local, but text from a meeting could still reach a cloud model if I send it there. Have I got that right?**

A: Yes, that matches what the plugin's listing in the Claude marketplace says. The listing treats audio and text differently. For audio the claim is absolute: Minutes never uploads it, and transcription runs on your own machine. For meeting text the claim is conditional: text leaves your device only when you explicitly send policy-authorized context to a connected cloud agent or summarizer. Two things therefore have to be true before text goes out. You have to send it explicitly, and the context has to be policy-authorized.